An analyst writing an anonymous profile of a company for sale has two doubts. He is unsure whether he can call the client a leader, and he can't decide how many financial figures to show.

The teaser skill in the Investment Banking plugin of Anthropic's anthropics/financial-services repository addresses both in its notes on teasers, the one-page blind summaries used in sell-side M&A. On wording, it advises aspirational but accurate language: "leading", "differentiated" and "high-growth" are fine if true. The analyst can therefore use such a word only where the facts support it. On numbers, the skill says to include enough financial detail to qualify serious buyers "but not so much that tire-kickers waste your time". Tire-kickers here are parties who look without real intent to buy.